`cma-server.workspace=true` is the label that finds sessions' `/workspace` volumes in self-hosted Claude Managed Agents on Docker Compose. Each volume is named `<project>-ws-<session-id>`, and `docker volume inspect <name>` shows when it was created. To save files in a restore, list the volumes, take both values from a volume's name, and copy:

```bash
docker volume ls --filter label=cma-server.workspace=true

project=<project>
session=<session-id>
docker volume inspect "$project-ws-$session" >/dev/null &&
docker run --rm --pull never --user 0 --entrypoint tar \
  --mount "type=volume,source=$project-ws-$session,target=/workspace,readonly" \
  "$project-sandbox" -C /workspace -cf - . > "workspace-$session.tar"
```